The "Meeting SDK Web Component View 5-Minute Preflight Runbook" is a checklist in the Zoom plugin, a Claude plugin for planning, building and debugging Zoom integrations. The plugin lives under `partner-built/zoom-plugin` in Anthropic's knowledge-work-plugins GitHub repository. The runbook is meant to be used before deep debugging begins. It describes itself as an operational convention that is recommended rather than a required skill file, and it states that the entrypoint of the skill is `SKILL.md`.